**Q: Added `user-agent` under `headers:` on an upstream and now the Claude apps gateway won't boot. Why?**

`user-agent` is a name the gateway reserves. When an upstream's `headers:` map in `gateway.yaml` uses a reserved name, the gateway refuses to start, and the startup error names the offending header. Reserved names include:

* `authorization` and `x-api-key`
* `host`, `content-type`, and `user-agent`
* any name that starts with `anthropic-`, `x-goog-`, `x-amz-`, or `x-amzn-`

To identify traffic to your proxy, pick a name of your own, such as `x-source: claude-apps-gateway`. Remember that `headers:`, which adds fixed headers to one upstream's requests, requires Claude Code v2.1.277 or later on every gateway replica.